Getting the Claude Messages API to condense earlier turns by itself at a token threshold takes two additions to an ordinary request. One is a beta header written with hyphens, `compact-2026-01-12`. The other is an edit listed under `context_management.edits`, whose type uses an underscore and an unbroken date:

```python
context_management={"edits": [{"type": "compact_20260112"}]}
```

Together they switch on threshold compaction, which is in beta. The hyphenated form belongs in the header (the `betas` list in the Python SDK), and the underscored form belongs in the edit's `type` field.